Financial analysts at Kofi's firm complain that a reporting tool gets cut off after three minutes in the Claude tab of Claude Desktop on 3P (third-party deployment). Their exports take about ten minutes, and they have been splitting each request into small pieces.

Kofi can raise the limit with the managed-configuration key `mcpToolTimeoutSec`, available since version 1.37937.0. It is an integer from 60 to 3,600 that sets the per-call timeout for MCP tool calls, in seconds:

```json
{"mcpToolTimeoutSec": 900}
```

Setting it changes two more things. The value applies in Code too, where calls have no timeout while the key is unset. Time spent on forms, file approvals and transfers also counts toward the limit. For that reason, writing 180, the same number as the Claude tab's unset timeout, allows less time than leaving the key out. Kofi picks a value with room for those waits.